**Meeting notes: choosing how a catalog assistant reads files from the Claude Files API**

*Topic.* A furniture retailer's assistant answers questions from product catalogs. The catalogs are uploaded once through the Files API and identified by `file_id`. The deployment runs on Claude Platform on AWS, and a second deployment on another platform is possible.

*Option A: Messages API.* Each request refers to the catalog's `file_id` in a `document` block. The group noted that this is the widest route. The Messages API is the single API for which the Files API is Available across the Claude API, Claude Platform on AWS, Claude Models on Google Cloud (Anthropic managed), and Microsoft Foundry (hosted on Anthropic), on all models in each case.

*Option B: Managed Agents.* Catalogs are mounted read-only in the session's sandbox under `/mnt/session/uploads`, and anything the agent writes to `/mnt/session/outputs/` can be downloaded with the Files API. A second deployment of this design could go to the Claude API or to Claude Models on Google Cloud (Anthropic managed), with any model. Microsoft Foundry (hosted on Anthropic) does not list Managed Agents for the Files API.

*Current platform.* Neither option is blocked. Claude Platform on AWS marks both the Messages API and Managed Agents as Available for the Files API, on all models.

*Old catalogs.* Someone asked whether last season's uploads vanish once they stop being referenced. They do not: files are retained until explicit deletion or their configured expiration, the retention detail that accompanies the Files API's "Not eligible" status for zero data retention.

*Decisions.* Build option A, keeping all four platforms open. Delete each superseded catalog when its replacement is uploaded.